**One place to govern members' own connectors in Slack**

An admin who wants organization-wide control over what Claude holds for review when members use their own claude.ai connectors in Slack doesn't configure channels one by one. A single group of Claude Tag settings, available to Team and Enterprise admins, covers all workspaces and all channels at once. To reach it, open `claude.ai/admin-settings/claude-tag`, look under **Claude's access**, and select the tab named **Personal connectors**.